**How much does each unlink call cut?**

A user profile in Linked billing (Claude Platform OAuth, a Beta Service that can change and might not suit production) is joined to a customer's Claude organization by a connection. A back end can end connections at two levels of precision.

**One connection.** Only the revocation request to `auth.claude.com` can do this. It takes a `connection_id` and your app's client authentication, and it needs no beta header. In Python:

```python
import os
from pathlib import Path

import httpx2  # comes with the Anthropic SDK

response = httpx2.post(
    "https://auth.claude.com/v1/oauth/revoke",
    json={
        "connection_id": "ocon_01HV9Z",
        "client_id": "clid_01ABcDeFgHiJkLmNoPqRsTuV",
        "client_assertion_type": "urn:ietf:params:oauth:client-assertion-type:jwt-bearer",
        "client_assertion": Path(os.environ["CLIENT_ASSERTION_FILE"]).read_text().strip(),
    },
    timeout=10,
)
```

**Every connection of your app on the profile.** Two calls have this reach. One is the same revocation request with `user_profile_id` in place of `connection_id`. The other is the Claude API unlink endpoint, `POST /v1/user_profiles/{id}/unlink` on `api.anthropic.com`:

```bash
curl https://api.anthropic.com/v1/user_profiles/uprof_01HV9Z/unlink \
  -H "authorization: Bearer $ANTHROPIC_AUTH_TOKEN" \
  -H "anthropic-version: 2026-10-21" \
  -H "anthropic-beta: user-profiles-search-2026-08-30" \
  -H "content-type: application/json" \
  -d '{"oauth_app_id": "clid_01ABcDeFgHiJkLmNoPqRsTuV"}'
```

The client ID `clid_01ABcDeFgHiJkLmNoPqRsTuV` appears in both samples under different names: `client_id` for revocation, and `oauth_app_id` in the JSON body for the unlink endpoint. The profile ID `uprof_01HV9Z` sits in the endpoint's path.

The credentials differ too. The unlink endpoint accepts the operator service account's access token, held here in `ANTHROPIC_AUTH_TOKEN`, rather than a client assertion. It also requires the `user-profiles-search-2026-08-30` beta header.

Decide on reach first. If the job is to end exactly one connection and leave any other in place, the unlink endpoint is too broad, and a revocation by `connection_id` is the call to make.